**Agent on `claude-sonnet-5`, advisor on `claude-opus-5-6`. Whose price applies to a consultation, and where do I see the tokens?**

The advisor's price applies. In Claude Managed Agents (beta), consultations are billed at the advisor model's rates, so in your setup they're charged as `claude-opus-5-6` usage rather than `claude-sonnet-5` usage.

The tokens are reported in two places: the usage of the advisor thread that ran the consultation, and the session's usage totals. Since the totals already include them, adding advisor thread usage on top would count those tokens twice.

A session budget is charged for consultations as well, at the advisor model's list price. Budget amounts are in cents, so "500" means $5; size yours with room for the advisor's share.